**Q: What's the difference between the two role types in the Claude platform's beta Workspaces API? One has "NoBilling" in its name.**

They differ by a single value. `BetaWorkspaceRole` is the full set of five Workspace roles, while `BetaNoBillingWorkspaceRole` is that set without `"workspace_billing"`. That leaves `BetaNoBillingWorkspaceRole` with four values:

- `"workspace_admin"`
- `"workspace_developer"`
- `"workspace_restricted_developer"`
- `"workspace_user"`

All four strings are spelled the same way in both types. Any `BetaNoBillingWorkspaceRole` value is also a `BetaWorkspaceRole` value, but `"workspace_billing"` belongs only to `BetaWorkspaceRole`.